Marisol runs a small archive of oral-history recordings, scanned letters and photographs. She wants to build an application that works across all of these media, and she would like help from Claude that is specific to one framework. Pixeltable, a plugin listed in the Claude marketplace on claude.com, is meant for this kind of project. It helps users build multimodal AI applications, meaning applications that handle more than one type of data, with Pixeltable's declarative table framework. In that framework the work is organized around tables and computed columns, which are columns whose values are produced automatically when a row is inserted. Marisol can find the plugin at claude.com/marketplace/plugins/pixeltable, and she can start a project by typing `/scaffold`.